An editor that validates Bundle instructions before saving them should measure the UTF-8 encoded text instead of counting characters. Up to 10,000 bytes passes the length check, and anything longer gets a `400` response. The check runs in the beta Claude Tag API, available only to Claude Enterprise organizations, when a Claude Tag Bundle's new text is sent in the `instructions` field of Update Bundle.